A QA lead restricted her browsing agent to one site, then found in her logs that the browser had followed a redirect to another host without her address check ever running.

That is expected in the beta browser toolset (`browser_toolset_20260801`) of the Anthropic TypeScript SDK. The `urlPolicy` option sees only the address the model asks for. Redirects, subresources and navigations that a page starts bypass it, so the driver (her subclass that controls the browser) must intercept requests. The toolset does not expose the policy, so the driver keeps its own reference:

```ts
// in the driver's constructor
this.policy = options.urlPolicy;

// in the request handler
await this.policy?.({}, url);
```

The `await` matters, because an async policy that is not awaited refuses nothing. Any exception should abort the request. When she refuses a navigation that the page started, the driver reports it as a `{ type: 'navigation_refused' }` state change.